An engineering manager at a furniture retailer finds an unfamiliar key ID in an old deployment note. Asking "who made this?" in the team chat brings no answer.

He can look it up with the Admin API's Retrieve API Key endpoint, `GET /v1/organizations/api_keys/{api_key_id}`, authenticated with an Admin API key. The example response has two objects that refer to a user:

```json
{
  "created_by": {
    "id": "user_01WxYzAbCdEfGhJkMnPqRsTu",
    "type": "user"
  },
  "principal": {
    "type": "user_actor",
    "user_id": "user_01WxYzAbCdEfGhJkMnPqRsTu"
  }
}
```

The field `created_by` answers his question: it identifies the key's creator through an `id` and a `type`, here `"user"`. The separate `principal` object has `type` `"user_actor"` and stores its identifier under `user_id`. Both hold the same user ID in this example, but the property names differ, so parsing code reads `created_by.id` and `principal.user_id`.